**Q: I keep losing track of which builder gets the ID and which gets the model when creating a Claude batch in Java. Can you lay it out?**

A Message Batches API submission in the Java SDK has three layers. The outer `BatchCreateParams.builder()` collects requests through `.addRequest(...)`. The middle `BatchCreateParams.Request.builder()` takes the `customId`, your own label for finding the result later, plus `.params(...)`. The inner `BatchCreateParams.Request.Params.builder()` holds the model, token limit and message.

```java
MessageBatch batch = client.messages().batches().create(BatchCreateParams.builder()
    .addRequest(BatchCreateParams.Request.builder()
        .customId("request-1")
        .params(BatchCreateParams.Request.Params.builder()
            .model("claude-opus-5-6")
            .maxTokens(16000L)
            .addUserMessage("Explain how tides form")
            .build())
        .build())
    .build());
```

Each layer closes with its own `.build()`, and `client.messages().batches().create(...)` returns a `MessageBatch`.